"Why did it fix only the first guest's bio?" asks a developer of a podcast publishing tool. The prompt held four speaker bios and said to put the opening bio's job title in bold. The developer assumed that the other three would get the same treatment.

Claude Opus 4.8 takes a prompt literally and explicitly, and this is most pronounced at lower levels of the effort parameter, the setting that trades capability for speed and cost. An instruction about one item is not silently extended to the others, and requests that were never made are not inferred.

To have a rule cover everything, the prompt has to state its scope. A general wording is:

```text
Apply this formatting to every section, not just the first one
```

For the podcast tool, the developer writes: "Put the job title in bold in all four bios."